**A reworded tool description invalidates earlier thinking**

Polishing one sentence in one tool's description partway through a Claude Fable 5.1 conversation makes all thinking blocks from before that moment invalid. The tool's name and `input_schema` may be identical, and the other tools untouched, yet the result is the same. The Claude API matches tools by their complete definitions, with description alongside name and schema. This comparison belongs to the preserved-thinking prefix check, the test that content preceding a replayed thinking block has not changed.